Two remote Model Context Protocol (MCP) servers in the same Messages API request don't have to be treated alike. Under Claude's beta MCP connector, each has a distinct address, name and token, and one server's tools can be deferred while the other's are left unconfigured. The deferral is written per toolset, as `defer_loading` inside `default_config`.

```json
{
  "mcp_servers": [
    { "type": "url", "url": "https://mcp.example1.com/sse", "name": "mcp-server-1", "authorization_token": "TOKEN1" },
    { "type": "url", "url": "https://mcp.example2.com/sse", "name": "mcp-server-2", "authorization_token": "TOKEN2" }
  ],
  "tools": [
    { "type": "mcp_toolset", "mcp_server_name": "mcp-server-1" },
    { "type": "mcp_toolset", "mcp_server_name": "mcp-server-2", "default_config": { "defer_loading": true } }
  ]
}
```